# Design note: review controls and isolation controls in Claude Code

Claude Code is developed under Anthropic's security program, whose resources, including the SOC 2 Type 2 report and ISO 27001 certificate, are available at the Anthropic Trust Center (trust.anthropic.com). Within the product, it helps to separate controls that review an action from controls that confine it.

**Review.** The permission system determines whether an action may proceed. In auto mode, the reviewer is a separate classifier model rather than you, and it blocks actions it judges unsafe. The handover is partial: Claude Code approves some actions outright, sends others to the classifier, and continues to ask you about some. Explicit ask and deny rules remain in force, and an organization may turn auto mode off.

**Isolation.** The sandboxed Bash tool runs Bash commands with filesystem and network isolation. You configure it with `/sandbox`. When the goal is to restrict Bash commands at the operating system level, sandboxing is the feature to turn on.

**A known gap in review on Windows.** Enabling WebDAV may allow Claude Code to trigger network requests to remote hosts while bypassing the permission system. For that reason Anthropic advises Windows users against enabling WebDAV, and against giving Claude Code access to paths such as `\\*` that may hold WebDAV subdirectories. Microsoft has deprecated WebDAV over its security risks.

| Need | Control |
|---|---|
| Have a model screen actions | Auto mode |
| Keep your own rules in auto mode | Ask and deny rules |
| Confine Bash commands at the OS level | `/sandbox` |
| Avoid the Windows permission bypass | Keep WebDAV off |